`Invalid activity_id format: 'activity_invalid123'` is an example of the cursor error on the Activity Feed of the Claude Platform Compliance API. It is a 400 `invalid_request_error`, and the quoted part echoes the value that was sent. The feed returns it when `after_id` or `before_id` is neither a cursor that the API issued nor a well-formed activity ID. To page safely, copy `first_id` or `last_id` from the previous page and stop when `has_more` is `false`.